**I searched the state file for my vault token and found nothing. Did it ever reach the API?**

*New to this. I applied an `anthropic_beta_vault_credential`, and other settings show up in state, but the token value is nowhere, and the plan didn't print it either.*

A missing token is the intended behavior and doesn't mean that the value was dropped. The secret arguments of `anthropic_beta_vault_credential` in the Anthropic Terraform provider (beta), such as `token_wo` and `secret_value_wo`, are write-only. A write-only argument is one whose value Terraform sends to the API but never stores, either in state or in plans. You can't read the secret back afterward, since the API never returns secrets. Terraform also can't see when the value changes, so change the companion argument, such as `token_wo_version`, whenever you need to send a new one.